**Checking the sent status of Zoom event emails**

To see the sent status of an event's emails, call the path that ends in `send_status`, which needs both an event ID and an email type ID. Its operation ID is `listEmailSentStatuses`:

```
GET /zoom_events/events/{eventId}/email_types/{emailTypeId}/send_status
```

An event's email types are listed by the shorter call GET `/zoom_events/events/{eventId}/email_types`, named `listEmailTypes`. The Zoom plugin in Anthropic's `knowledge-work-plugins` repository lists these two GET requests as the whole Emails tag of the Zoom Events API.